**We run two Claude Enterprise orgs. If I query a marketplace ID from org A with org B's key, I expect a 403. Correct?**

You get a `404`. The Plugins API answers the same way for a marketplace that belongs to another organization as for an ID that matches nothing, provided the ID begins with `marketplace_`. The status code therefore cannot tell you whether you mistyped the ID or picked the wrong organization's key, so check both.

The other error to handle is `400`, returned when the `marketplace_id` is missing the `marketplace_` prefix. Sending a plugin ID such as `plugin_01Hq3vX8kZcN2mB7pR4tY9wL` in that position would trigger it. A well-formed ID looks like `marketplace_01VbNcMxZaSdFgHjKlQwErTy`.